# Prompt review: asking Claude Cowork to redline an MSA

A reviewer submitted this prompt for a master services agreement (MSA) review in Claude Cowork:

```
Look over this MSA and tell me if anything is risky.
```

**Comment 1: no baseline.** The prompt never says what "risky" is measured against. Name the team's contract playbook, so that green, yellow and red describe distance from your own standard positions rather than from a textbook.

**Comment 2: no fix requested.** Ask for two things on every problem clause: redline language that is ready to paste, and a rationale that will hold up with counsel.

**Comment 3: no guidance on depth.** Standard clauses deserve one line. The detail belongs where the risk is.

The recommended contract redlining prompt addresses all three comments:

```
Review this MSA clause by clause against our contract playbook. For each clause, mark it green, yellow, or red against our standard, explain why in one or two sentences, and where it's yellow or red draft the redline and the rationale for opposing counsel.
```

"Against our standard" sets the baseline, the one-or-two-sentence limit keeps explanations short, and drafting is confined to yellow and red clauses.

**Two optional improvements.** Append "flag anything you're not confident about" to the prompt, and the draft will show you which items to check first. Separately, put an example that you like, such as a past review, into the working folder that holds the MSA and playbook. Claude then matches that example's structure and voice.